Kwame's agent writes pleasant paragraphs about each support ticket, but his dashboard needs fields it can store and sort. He has been pulling the priority and category out of the text with regular expressions, and the script breaks whenever the wording shifts.

Since he built the agent in the `anthropics/agent-sdk-workshop` repository, the fitting starting point is the recipe `extend/structured-output.md`. It covers getting machine-readable JSON output instead of prose, that is, output a program can parse directly rather than sentences written for a person. The recipe sits in the `extend/` directory with the repo's other recipes for going further, and it applies patterns already taught in the guided demo and breakouts without adding new concepts. It should not be confused with `extend/connect-a-real-api.md`, which deals with replacing mock JSON data by a real API call.